**Theme picker and output style picker in Claude Code 2.1.286**

The theme picker and the output style picker were both revised in Claude Code 2.1.286, released September 30, 2026. The theme picker became a scrolling list that fits the terminal instead of pushing the preview off screen. The output style picker started opening on your current style instead of Default, with each style's description on the line under its name. Number keys stopped picking entries in either one.